**Skill list and tool names after a Claude Code conversation is compacted**

A user who wants to see which tools were called before a conversation was summarized can press Ctrl+O and read their names in the compaction summary of the transcript view, an addition in Claude Code 2.1.304. That release also gives Claude the list of skills once more after each compaction. For reloading, it sends just the skills that are new or have changed, which is the updated behavior of `/reload-skills`.